Beta headers have one job on Claude Platform: they let a developer reach experimental features and new model capabilities ahead of their inclusion in the standard API. An example is `managed-agents-2026-04-01`, which dynamic workflows in Claude Managed Agents require. Dynamic workflows are in beta, and they let an agent write a program that runs many agents and combines what they return.